**A short note to pass along after creating the Azure key**

After making a key in Azure Key Vault for Claude's customer-managed encryption keys (CMEK), write down where the vault lives, what the key is called, and which tenant it belongs to. The colleague who registers the key on Claude Platform or Claude Enterprise cannot finish without those three values. They type them into **Vault URI**, **Key name** and **Tenant ID**. A fourth field, **Client ID**, is left blank. Before pressing **Add**, they also compare the key against the **Organization tag** that the dialog shows.